Batch pricing on the Claude API applies to Messages requests sent through the Message Batches API, which processes them asynchronously. All such usage is charged at 50 percent of standard API prices. Each model has two rates, one for batch input and one for batch output, both quoted in dollars per MTok, where MTok stands for million tokens. Claude Opus 5.6, for instance, lists $2 / MTok for batch input and $10 / MTok for batch output.